**Five steps from scoping to output**

Taking a due diligence checklist from the first conversation to a finished deliverable can be broken into five stages: establish the scope, build checklists workstream by workstream, track the status of each item, keep a summary of red flags and then produce the output. That is the order Claude is told to follow by the dd-checklist skill, which Anthropic publishes in the private-equity vertical plugin of its GitHub repository anthropics/financial-services.